Leaving **Send file content** off means that a Claude Enterprise organization's AI security server doesn't get the whole uploaded file, but it can still decide whether to accept it. A file's metadata and sensitivity labels are sent, and the server can base its allow or deny verdict on the Microsoft Purview sensitivity labels (MIP labels). Some uploads fall outside the beta file checks that this depends on. Within Inference hooks, the pattern is called a sensitivity label check.